**Our build machine ran out of disk in the middle of an agent run. Can the TypeScript Agent SDK tell me what didn't get saved?**

With Claude Code v2.1.317 or later, yes. Look for `SDKSessionWritesLostMessage`, a system message with `subtype: "session_writes_lost"`. It means Claude Code couldn't save changes to `~/.claude.json` or part of a session transcript because the disk or the disk quota was full.

The `error_code` field is `"ENOSPC"` or `"EDQUOT"`. The `lost` array tells you what wasn't saved and can contain `"transcript"`, `"global_config"` or both, where `"global_config"` refers to `~/.claude.json`. An optional `transcript_session_ids` array names the sessions whose transcripts lost lines. Free up space before you start the next run.